Account deletion is the way to delete all data associated with a Claude account on Anthropic's consumer products, such as Claude Free and Claude Pro. The action is permanent. Once the account is deleted, the user cannot recover the account, and the user cannot recover its conversation data either.